Triangulation, in the synthesize-research skill of Anthropic's product-management plugin (anthropics/knowledge-work-plugins on GitHub), means strengthening user research findings by combining multiple data sources. The skill names three kinds. Methodological triangulation asks the same question with different methods, for example interviews plus a survey plus analytics. Source triangulation applies the same method to different participants or segments. Temporal triangulation looks for the same observation at different points in time.